**Q: Second turn, Claude Messages API, breakpoints on tools, instructions, RAG docs and the last user message. Which tokens count as written and which as read?**

Assume the request only adds a new user message, leaves earlier content alone, and moves the fourth `cache_control` breakpoint onto that new final message. The written tokens, reported in `cache_creation_input_tokens`, are the new conversation segment: the previous assistant turn plus the new user message. The read tokens, reported in `cache_read_input_tokens`, are everything cached before: tools + instructions + RAG documents + previous conversation. `input_tokens` counts only tokens after the final breakpoint, so it stays near 0 when that breakpoint is on the final message. The same breakdown applies to later turns that follow this prompt caching pattern within the cache lifetime.